A provider NPI that is not found in the database "will result in automatic DENY per policy," according to one example message for a failed lookup during prior authorization review. The message illustrates a general instruction: whenever an MCP or WebFetch lookup runs into an issue, Claude should state both what went wrong and what happens next. That instruction and its example belong to the MCP transparency rules of the prior-auth-review-skill in Anthropic's anthropics/healthcare repository.